**AgentPhone: questions and answers**

**What is AgentPhone?**
It is a connector in the Claude marketplace that gives AI agents their own phone line. The tagline on its listing reads "Phone numbers for AI Agents."

**How does it connect to Claude?**
The connection runs through OAuth, a sign-in method in which you grant access using an account you already hold. For this connector, that is your AgentPhone account. The listing says connecting takes seconds.

**Is an API key needed?**
No API key is required in Claude.

**Where do I get an account?**
Accounts are created at agentphone.ai, where sign-up is free.

**What can it do once connected?**
AgentPhone exposes five groups of capabilities over MCP, the Model Context Protocol that makes tools available to a model:

1. Phone numbers
2. Messaging
3. Calls
4. Agents
5. Contacts and usage

**Can it keep track of the people an agent talks to?**
The contacts and usage group manages an address book. Its contact tools are `manage_contact` and `list_contacts`.

**How can I see how much I have used?**
The same group tracks message usage, call usage and number usage. It includes the tools `get_usage` and `account_overview`.